`gateway.drainSeconds` is an upgrade option in the Helm chart for the Claude Enterprise MCP tunnel stack. It sets how long a tunnel client that is stopping gives its open calls to end. The default is 60 seconds and the maximum is 300 seconds. It's set as `drainSeconds` under the existing `gateway` key in `values.yaml`.